**Q: My dashboard feels cramped when Claude shows it inline in the chat. Is there any way to give it more space?**

Yes, there are two larger layouts. An MCP App, the interactive UI that your MCP server renders in a Claude conversation, can appear in the side panel next to the conversation, or it can go full screen. Both are meant for an app that needs more room than the conversation offers.

One caveat applies to the side panel: not every organization has it. Confirm that your organization has access before you design around that layout. Do your testing in the unified Claude experience, which combines chat and Cowork, but don't treat having that experience as proof of access, because the two are separate.